**Q: Which argument and field names trip people up on the TRES `report` GraphQL query?**

The tres-report-create skill in the TRES Finance plugin lists three names that fail silently when they are wrong. To sort results, the argument is `ordering`, not `orderBy`. The field that holds the download address is `link`, a presigned S3 URL, and not `downloadUrl`. The field that gives the report type is `exportFormat`, not `exportType`. The skill's polling query uses all three correct names:

```graphql
query($name: String, $ordering: String, $limit: Int) {
  report(name: $name, ordering: $ordering, limit: $limit) {
    results { id name status link reportSize exportFormat createdAt }
  }
}
```